Paths change between host and container in the Docker Compose quickstart for MCP tunnels (Claude Platform, research preview). The host file `./config/mcp-proxy.yaml` becomes `/etc/mcp-gateway/config.yaml`, and the certificates in `./data` show up under `/data`. The `:ro` suffix makes each mount read-only:

```yaml
volumes:
  - ./config/mcp-proxy.yaml:/etc/mcp-gateway/config.yaml:ro
  - ./data:/data:ro
```

The container that receives them runs the image `us-docker.pkg.dev/anthropic-public-registry/images/mcp-proxy`, pinned by a sha256 digest. In the compose file this service is named `mcp-proxy`.